**My agent's needs shift mid-conversation, so I rebuild the `tools` array every few turns, and my Claude API cache hits vanish. What should I do instead?**

Stop modifying the list and use deferred loading. Editing tool definitions invalidates the entire prompt cache, so keep a small group of always-loaded tools cached and mark the others with `defer_loading`.

Deferred tools are left out of the system-prompt prefix. The model finds them through tool search when it needs them, and each discovered definition is appended inline to the conversation history as a `tool_reference` block. Nothing in the prefix changes when that happens, which lets you keep the same cache hit on every turn while the model gains access to more tools.